**Prompt, harness or open judgment: three places for agent behavior**

Outtake built its Recon Agent, a long-running autonomous cyber investigator, on Claude using Claude Code and the Claude Agent SDK. Anthropic's July 22, 2026 article on the build reports how the team decides where a behavior belongs. The harness below is the environment of memory, tools, skills and guardrails that supports the agent.

| Place | What it offers | Outtake's view |
|---|---|---|
| System prompt | Flexibility | Instructions may work initially but are likely to be ignored as the agent runs longer |
| Harness guardrails, hardcoded at the orchestration layer | Stability | The home for whatever the agent must do every time |
| Low-level judgment calls | Room to improvise | Keep constraints out, since the best results come from this space |

**The prompt.** Jack Hayford, engineering lead for Outtake's agent platform, said that in long-running agents that get complicated over time, "prompts are suggestions." When an agent misbehaves, the natural response is to slip "when X happens, make sure you do Y" into the system prompt. He warned that every word of that prompt will probably be ignored eventually.

**The harness.** His advice for must-do behavior is: "Pull these things out of the prompt and put them into the harness." The agent then no longer has to think about them, and it has more context space and attention for areas where it can thrive.

**The improvisation space.** Hayford described giving an agent open-ended tools such as a filesystem and bash as "a huge step change." Outtake observed plenty of runs in which a tool broke, for example through a network hiccup, and the agent worked around it and reached a successful outcome. He attributed this to a strong harness combined with the freedom to improvise.